A product manager at a travel company sees software getting quicker to build and asks where her team's attention should go now.

Nate Parrott, the Anthropic product designer who built Claude Design, has an argument on that point. As models get better at building production software, he says, the work that matters most moves earlier in the process. He lists three parts of it: having good ideas, getting everyone aligned, and collecting feedback while an idea is still early. His own routine, described on July 24, 2026, follows from this view. He uses Claude Design every day for what he calls "bread-and-butter design work." One example is wireframing early ideas, that is, making rough layouts. Another is generating 15 versions of a flow to collect feedback from colleagues.